**What it takes to have Claude triage incidents in Slack**

Getting Claude to monitor an incident channel and triage immediately is the last step of a short sequence. Before it, the organization owner has to bring Claude into the on-call Slack channel, help link it to the appropriate connectors and the GitHub repo, and set up Claude Code Remote. The organization must be on either a Claude Team plan or a Claude Enterprise plan. Claude joins the on-call channel through Claude Tag, following the steps Anthropic CI engineer Sachin Malhotra listed in August 2026.